# How to set up ZDR and 30-day retention workspaces for end customers

These steps apply to the Claude API, Claude Platform on AWS, and Claude Models on Google Cloud (Anthropic managed). They split your customers (end customers) into those eligible for zero data retention (ZDR) and those who aren't, for the models that your Platform Zero Data Retention terms cover.

1. **Create one workspace per group.** An organization admin does this. Neither group belongs in the Default Workspace; on the Claude API, it is open to every user whose organization role allows API access.

2. **Review each new workspace.** Nothing is copied from your other workspaces, so look at spend limits and rate limits before use, and at data residency settings if you use US-only inference. If your ZDR terms were signed outside the Verification Portal, ask your account team before any traffic goes through a new workspace.

3. **Turn on 30-day retention for the ineligible group.** This is also an organization admin's job. If your Business Associate Agreement (BAA) covers protected health information (PHI) only when you use ZDR, keep PHI out of this workspace. Using PHI with a model that requires 30-day retention means asking your account team about a separate HIPAA-ready organization, and sending no PHI until they confirm it's ready.

4. **Connect the workloads.** On the Claude API, issue a credential for every workspace a workload uses; a service account's federated token is one option. On Claude Platform on AWS and Claude Models on Google Cloud (Anthropic managed), each request names its workspace instead.

5. **Test on the Claude API.** Send one request through each workspace and compare the `anthropic-workspace-id` response header with that workspace's ID. While ZDR access is still off, pick a model that doesn't require data retention.